A university lab has idle servers, and its systems administrator, Olga, would like agent sessions to run on them. She also wants sessions to keep notes in shared memory.

The `self-hosted-sandboxes/` quickstart in Anthropic's claude-quickstarts repository runs Claude Managed Agents sessions on hardware you control. A self-hosted environment is a work queue: a host process polls it with the environment key and starts one short-lived Docker container per claimed session.

Olga can compare two Docker variants. `docker/` is the all-CLI baseline. `docker-memory/` runs the Python SDK worker in the container, so each session mounts a memory store at `/mnt/memory` and syncs it back. That variant also keeps the environment key out of the containers by using a per-session token. For sessions that need a memory store, `docker-memory/` is the variant she would start from.